To stop typos from reaching production, the developer of an observatory's telescope-control helper wants a startup check: reject any configured Claude 5 generation model that can't take screenshots and work the mouse and keyboard.

That ability is the computer use tool on Claude Platform. The Claude 5 generation models listed as supporting it are:

- Fable: `claude-fable-5-2`, `claude-fable-5-1`, `claude-fable-5`
- Mythos: `claude-mythos-5-2`, `claude-mythos-5-1`, `claude-mythos-5`
- Opus: `claude-opus-5-6`, `claude-opus-5-5`, `claude-opus-5`
- Sonnet: `claude-sonnet-5-6`, `claude-sonnet-5-5`, `claude-sonnet-5`
- Haiku: `claude-haiku-5-5`

These thirteen IDs can go into the check. A match on the ID covers only half of the configuration, because the accepted tool version varies by model. Claude Opus 5.5 on the Claude API, for example, accepts only the `computer_toolset_20260801` toolset and returns a 400 error for earlier versions, so the check should validate the model and the tool version together.